**`pane:next` and `pane:previous` in Claude Code**

`pane:next` shows the next open pane and `pane:previous` shows the previous one, where a pane is an area drawn by a Claude Code mod. Neither action has a default key. Unlike the scroll, resize and close actions, which belong to the `Pane` context, these two apply in the `Global` context, and they do so while more than one pane is open. The example below assigns two chords of your choosing in `~/.claude/keybindings.json`:

```json
{
  "bindings": [
    {
      "context": "Global",
      "bindings": {
        "ctrl+x n": "pane:next",
        "ctrl+x p": "pane:previous"
      }
    }
  ]
}
```